**Troubleshooting: Claude isn't using content from my Agent Skill**

*Symptom:* An Agent Skill is installed, yet guidance from one of its files doesn't seem to influence Claude's work.

Skill content loads in stages, so an installed Skill isn't fully in context. Check each stage in order.

**1. Was the Skill triggered?** At startup Claude has only the `name` and `description` from the YAML frontmatter, about 100 tokens per Skill. The body of `SKILL.md` is absent until a request matches the description. Claude then reads the file using bash, with a command such as this one for a Skill named `pdf-processing`:

```bash
cat pdf-processing/SKILL.md
```

If no such read occurred, compare the request with the description, which must state both what the Skill does and when to use it.

**2. Is the bundled file referenced?** Claude opens bundled files only when they are referenced. A guide like `FORMS.md`, or a database schema, gets read through further bash commands when the instructions point to it. The `SKILL.md` body is Markdown and can hold links next to its headings and code examples. A PDF Skill might show a `pdfplumber` text-extraction snippet and follow it with this line:

```markdown
For advanced form filling, see [FORMS.md](FORMS.md).
```

**3. Did the task need the file?** Skipping a file can be correct behavior. Claude reads only what each task requires. A request to extract and summarize PDF text involves no form filling, so `FORMS.md` stays unread. In the same way, a task that needs only the sales schema loads that file out of possibly dozens, and the rest cost nothing.